**Questions about sandboxes and command approval in Claude Managed Agents**

Claude Managed Agents is a beta feature in which an agent runs as a session, a running instance that performs a task within an environment. These questions come up when developers first let such an agent run shell commands.

*When does the sandbox come into being?*
The service provisions it when the application sends a user event to the session.

*What controls how it is built?*
The environment configuration does. This Python SDK example, where `client` is an `Anthropic()` client, defines a cloud environment with `limited` networking and package managers allowed:

```python
environment = client.beta.environments.create(
    name="quickstart-env",
    config={
        "type": "cloud",
        "networking": {"type": "limited", "allow_package_managers": True},
    },
)
```

Code in a sandbox built from this configuration can reach public package registries and code hosts.

*Who decides which tool to call, and where does it run?*
Claude makes that determination in the agent loop, working from the user's message. Calls such as bash commands and file writes then execute within the sandbox.

*Is there an example in which a user approves a command first?*
Yes. The assistant-ui quickstart, at `managed-agents/assistant-ui` in the `anthropics/claude-quickstarts` GitHub repository, shows an inline Allow/Deny gate for every bash command ahead of its execution.

*What else does that app show?*
It is a spreadsheet analyst whose chat interface is made of assistant-ui primitives. The thread list consists of sessions, and one reducer transforms a session's event log into messages and tool cards.